Two groups at a freight logistics firm build on Claude: one writes a route-summary tool, the other a driver chat app. The platform owner gave each group its own workspace inside one Google Cloud project and assumed that this would keep them out of each other's batches and files.

Workspaces don't separate access on Claude Models on Google Cloud (Anthropic managed), the Anthropic-run Claude API reached through Google Cloud. The IAM roles, such as `roles/claude.user`, are granted on the project, so a role covers every workspace in that project. A developer on the chat app who holds `roles/claude.user` can also create and change resources in the route team's workspace.

The boundary that works is the project. The owner gives each team its own Google Cloud project and grants roles there. Each project has its own Anthropic organization, which needs its own setup.